**Registering an issuer whose URL is not publicly reachable**

An OIDC issuer whose URL cannot be reached publicly over HTTPS does not meet the requirement of `discovery` mode without a `discovery_base` in the Claude API's workload identity federation, since Anthropic needs to fetch the discovery document in that configuration. Two other key modes never request the issuer URL and use it purely for comparison with the token's `iss` claim. Those modes are chosen in Create Federation Issuer (`POST /v1/organizations/federation_issuers`) by setting `jwks.type` to `explicit_url` or `inline`.